When a model refuses a request, a fallback model can take over. The beta Rust SDK for the Claude API has no refusal fallback middleware, so this is requested from the server. On a platform without server-side fallbacks, the application retries on the fallback model itself. The server-side option is a beta named `server-side-fallback-2026-07-01`, enabled with `add_beta()` plus the `fallbacks` setter and the value `BetaFallbacksParam::Default`.

```rust
// params: anthropic::types::beta::messages::MessageCreateParams
let params = params
    .add_beta("server-side-fallback-2026-07-01")
    .fallbacks(BetaFallbacksParam::Default);
let message = client.beta().messages().create(params).await?;
```